A practice administrator remembers that AI once shaved minutes off tasks without freeing anyone's day, and she asks whether that has changed. Seth Hain, SVP of R&D at Epic, addressed this at Anthropic's "The Briefing: Enterprise Agents".

Looking back 12 to 24 months from that conversation, Hain said AI helped in segments of a workflow: physicians completing notes from the exam-room conversation, or Epic staff finding information in a knowledge base. The help was narrow, so people spent roughly the same total time and could not insert truly new work. In the last eight to 12 weeks, he said, that had started to shift. Moments when a human had to jump in became fewer, leaving a contiguous block in which agents work and produce a result somebody can engage with. He thought this was why AI felt qualitatively different.